**We have a code-review agent and several repos. Does that mean a separate Claude Managed Agents agent for every repository?**

No, because the repository is attached to the session and not to the agent. In the Managed Agents beta, agents are persistent: create one once, store its ID and reuse it. Each PHP call to `$client->beta->sessions->create` then names that agent, an environment, the vault holding the GitHub MCP credential and the repository to mount in `resources`.

```php
$session = $client->beta->sessions->create(
    agent: $agent->id,
    environmentID: $environment->id,
    asyncTools: ['type' => 'enabled'],
    vaultIDs: [$vault->id],
    resources: [
        [
            'type' => 'github_repository',
            'url' => 'https://github.com/org/repo',
            'mount_path' => '/workspace/repo',
            'authorization_token' => 'ghp_your_github_token',
        ],
    ],
);
```